Tomás has just added a webinar tool to Claude and is staring at an empty message box, unsure how to word his first request. He is a product marketer with a demo to schedule and a pile of signups waiting.

The Livestorm plugin's listing in the Claude marketplace supplies five example prompts he can copy or adapt:

- "Create a product demo event for next Wednesday with a morning and afternoon session"
- "Register these 50 signups for Thursday's product webinar'"
- "Show me which registrants attended more than 30 minutes of yesterday's webinar and rank them by engagement"
- "Pull attendance and registration numbers for last month's events so I can calculate the show-up rate"
- "List all team members with admin role across our Livestorm organization"

The first two match his immediate tasks.